**Question:** In Claude Code's sandbox, does Claude get told which network hosts are allowed, so it avoids everything else?

**Answer:** Not since Claude Code 2.1.243. That release changed the sandboxed Bash tool prompt so that it no longer lists the allowed network hosts. The aim is for Claude to attempt requests instead of assuming that any host missing from the list is blocked. When Claude attempts a request to a new host, you can approve that host. What 2.1.243 changed is the content of the Bash tool prompt, and approving new hosts stays with you.